Claude Startups, Anthropic's program for founders building companies on Claude, has two routes to eligibility. According to the October 6, 2026 announcement, a startup is eligible to apply if it was founded in the last five years or if it was funded in the last two years. An update dated October 13, 2026 said the current cohort was full and new applications were not being accepted at that time.